**Having Claude read Outlook mail and OneDrive files**

Two Microsoft-related needs are easy to confuse. Working with Claude inside the Office apps themselves is what Claude for M365 is for. Wanting Claude to read your Outlook mail and OneDrive files while you chat with it is a separate case: the data comes to the chat, and the Office apps aren't where the work happens. For that second case, use the Microsoft 365 connector.